Alexis Chapellier, creator of Wrench Board and second-place winner of the Built with Opus 4.7 hackathon, advised builders to go deep in the brainstorm and push back on the model. He uses Superpowers, a skills framework integrated into Claude that structures the brainstorm-then-plan steps. He starts in Claude Design, then hands off to Claude Code using the built-in button that shares the project directly. He said that during the hackathon Claude told him several times that things wouldn't fit in the time available, when in reality he had plenty of time.